Getting one plain string out of a Claude reply means gathering the text pieces and skipping any block of another type. A Python generator expression with a type check does this in one line, where `response` is the object returned by `client.messages.create`:

```python
text = "".join(block.text for block in response.content if block.type == "text")
```

The filter `block.type == "text"` selects text blocks from `response.content`, and the empty-string `join` merges them with no separator. This is how the March 13, 2024 Claude Cookbook recipe "Using Haiku as a sub-agent" reads its Claude API responses.